`tool_search` is the discovery tool in the client-side tool search pattern of the Claude Cookbook recipe "Tool search with embeddings" (November 24, 2025, Python). For a question such as "What's the weather like in Tokyo?", the intended sequence has three steps. Claude first calls `tool_search` to look for weather tools. The tool result then delivers the definitions of the matching weather tools. Finally, Claude uses one of the tools it has discovered. The recipe starts this example through its own conversation-loop function:

```python
run_tool_search_conversation("What's the weather like in Tokyo?")
```